**Using an identity provider token as the gateway credential in Claude Desktop on 3P**

Users of Claude Desktop on third-party (3P) can sign in at an external identity provider, after which the app presents their token to the LLM gateway as a Bearer credential. A gateway that skips the audience (`aud`) check would accept any token from the tenant, so that check is mandatory. With `inferenceCredentialKind` set to `interactive`, the provider is described in the `inferenceGatewayOidc` object (since 1.6889.0), now deprecated in favor of `inferenceIdpOidc` but still functional.